**The `ApiKeySource` type**

`ApiKeySource` is a type in the Claude Agent SDK for TypeScript. Version 0.3.234 updated it to include the values that the `system/init` message actually reports. Four values were named in that update:

```
ANTHROPIC_API_KEY
apiKeyHelper
/login managed key
none
```

The third value contains spaces and begins with a slash, and it is written exactly as `/login managed key`.